On Claude Enterprise, clicking **Add** for a Google Cloud KMS key sets off a check that may last up to 30 seconds. An admin on Claude Platform starts the check separately, after the key is listed under **Encryption keys** in the Claude Console, and sees either **Connected** on success or **Connection failed** otherwise. The control that launches this test of a customer-managed encryption key (CMEK) on Claude Platform sits next to the key and is labeled **Verify**.